A nonprofit's grant-writing helper is moving to a current Claude model. Its long prompt has been patched for years, while the prompt for its donor thank-you notes carries only a few stale lines. The developer wants to know what cleanup will yield for each.

The gain from a prompt audit scales with how dated the prompt is. One measured migration had two arms. In the harder arm, a heavily dated and extended prompt, the model upgrade alone barely moved accuracy, while auditing the same prompt recovered more than ten times the gap. The milder arm, with lightly planted cruft, measured about 2×.

She can expect the grant prompt to gain more, though her own eval must supply the real figures. Since the `prompt-audit` procedure is cheap and runs once, both prompts should go through it before any measurement she plans to keep.